The Google Cloud project is where IAM roles for Claude Models on Google Cloud (Anthropic managed) are granted. In this gcloud CLI example, `my-project-id` names the project, `--member` names a service account, and `--role` names the role:

```bash
gcloud projects add-iam-policy-binding my-project-id \
  --member="serviceAccount:my-app@my-project-id.iam.gserviceaccount.com" \
  --role="roles/claude.user"
```

The binding gives the service account the Claude User role, which lets it call the API.